Running out of models is possible, since a second Claude model can usually answer a declined request but may decline too. An app that resends refused requests in its own code therefore checks `stop_reason` once more after the loop. If the value remains `refusal`, no model answered, and wording written by the app is what the user reads. The rule is summed up as "the last refusal stands."